Questions about a drug's approval, prescribing information, adverse events, indications, contraindications, or interactions map to FDA databases. Clinical trial information is found in ClinicalTrials.gov, drug and drug target data in DrugBank, bioactive drug-like small molecules in ChEMBL, and chemical structures with biological activities in PubChem. These third-party sources are open to Claude via the ToolUniverse desktop extension for the Claude Desktop App, an integration platform that does not answer for their accuracy, completeness, or availability.